Sofia has a working Claude Code plugin for support-ticket triage but no idea what tests to write for it. She can have Claude draft them. In Claude Code v2.1.269 or later, from the plugin root:

```bash
claude plugin eval init
```

An interactive Claude Code session opens. Claude reads the plugin, asks what a good result looks like, and proposes prompts that should and shouldn't trigger it. It designs graders (pass/fail checks) for each, runs them once as a trial, and writes one case directory per prompt under `evals/`, each named after its prompt. When Claude says the suite is ready, Sofia leaves with `/exit` or Ctrl+D.

With a session already open at the plugin root, she can instead ask Claude to run the command; the same questions follow in that conversation. These calls count against her usage or bill.